**Environment variables and secret storage for a Claude API key**

Environment variables are the recommended way to pass a Claude API key to an application. In a cloud deployment, the provider's secret management solution can supply the key to the application through an environment variable without exposing it. Encrypted secret storage is preferred over dotenv files in cloud environments. For local work with dotenv, where secrets are kept in a `.env` file, that file must be listed in the source control ignore file, such as `.gitignore` for git, so that it is not published by accident.